An IT coordinator at a museum keeps an inventory of everything added to the staff's Claude setup. A colleague in ticketing wants a plugin for querying business data, and the coordinator must record exactly which tools come with it.

The Motley AI plugin, which gives Claude a semantic layer of shared metric definitions over a connected database, provides 13 tools:

```
create_model
delete
edit_model
get_identity
inspect
list_resources
query
report_feedback
resolve_feedback
save_memory
search
show_feedback
show_session
```

Names such as `delete` and `edit_model` may catch the coordinator's eye. The Motley AI listing states that Motley does not change the data in an organization's databases, that it reads only the data sources the organization connects, and that editing semantic definitions requires the editor role.